A greenhouse automation agent on Claude Managed Agents talks to an irrigation controller that reads its access token from the posted payload. The developer built a tiny relay server whose only job is to copy the token into the payload before forwarding each call, and wants to shut it down.

Vaults, which hold credentials for Claude Managed Agents, gained a setting for this on June 30, 2026. Environment variable credentials accepted `injection_location`, which controlled where the credential's value was substituted at egress, the point where the agent's request goes out. There were three choices of location:

- the outbound request headers
- the request body
- both

For the irrigation controller, the developer stores the token as an environment variable credential and sets `injection_location` so that the value is substituted into the request body. A service that reads tokens from headers would get the headers option instead.